Tomás builds a coding assistant and already knows which set of Git instructions his agent needs from a Model Context Protocol (MCP) server. He has been asking the server's author for a custom tool that would return the text as one large string.

No custom tool is needed under the MCP Skills Extension proposal (SEP-2640, created 2026-04-23). A skill is a directory of agent workflow instructions, and the proposal exposes every file inside that directory as its own MCP resource, by convention under the `skill://` URI scheme. Skills are addressed by URI and can be read directly. For a skill named `git-workflow`, the main file has this address:

```
skill://git-workflow/SKILL.md
```

Tomás's host can read that resource as it reads other MCP resources, and each supporting file in the directory is a separate resource too.